A facilities-services company has hundreds of Claude users, and its license administrator asks which seats have gone untouched for a month. The list that comes back stops at 20 names, and he wonders whether something was cut off by mistake. The limit is part of analytics chat, the Enterprise plan feature for plain-language questions about organization usage, open to accounts with analytics dashboard permissions. User-level results are capped: queries that list individual users return up to 20 users at a time. The cap applies to top spenders, inactive seats and least active users. A full list of 20 from "Which seats haven't been used in 30 days?" therefore shouldn't be read as the total number of inactive seats.